**Where to look when an scvi-tools model trains or integrates badly**

A researcher whose scvi-tools run ends in a NaN loss, whose batches fail to integrate, or who sees poor results from scANVI, totalVI, PeakVI, MultiVI or DestVI can find likely causes for training and integration problems, and code fixes for all of them, in one document. Anthropic ships that document with the scvi-tools skill of its Bio-Research plugin, a package for life science researchers in the anthropics/knowledge-work-plugins repository on GitHub. The path to it is `bio-research/skills/scvi-tools/references/troubleshooting.md`.